Every night a job at a property management firm prints "report created" as soon as the API call to Claude returns. Lena, who maintains it, worries that the message appears even when no spreadsheet has reached the folder.

She should test the download results instead of the response. The Claude Cookbook notebook "Claude Skills for financial applications" (October 15, 2025) does this in Python after a beta request to Claude's Excel Skill (`xlsx`). There, `excel_results` holds the results of downloading the generated files, and `print_download_summary` comes from the Cookbook's own `file_utils` module:

```python
from file_utils import print_download_summary

print_download_summary(excel_results)
if len(excel_results) > 0 and excel_results[0]["success"]:
    print("Financial dashboard Excel created successfully!")
```

The condition has two parts: the results must contain at least one entry, and the first entry's `"success"` value must be true. Lena moves her success message inside that `if` block.